**`tasks/cancel` in the MCP Tasks Extension**

`tasks/cancel` is the request that a Model Context Protocol (MCP) client sends to signal that it wants an in-progress task cancelled. It is defined by the Tasks Extension (SEP-2663, a Final Extensions Track proposal created 2026-04-27), in which a task is an asynchronous handle that a server returns for `tools/call` in place of a final result. The params hold one string, `taskId`:

```typescript
interface CancelTaskRequest extends JSONRPCRequest {
  method: "tasks/cancel";
  params: {
    taskId: string;
  };
}
```

The `notifications/cancelled` notification MUST NOT be used to cancel a task.